ARIA (Adaptive Runtime Intelligence), the factory-maintenance system that watches machines and generates diagnostics and repair plans, drew outside interest once the Built with Opus 4.7 hackathon ended. According to Anthropic's June 15, 2026 article on the hackathon's winners, companies working on exactly the problem that ARIA addresses reached out about the project after the results were announced. ARIA had won the Best Use of Claude Managed Agents prize.